The cloud team at a drone-inspection reporting company wants a fresh encryption key for the bucket that holds retained Claude data from its roofing-contractor clients. A junior engineer drafts a plan: make a new key, then disable the old one the same afternoon.

The first half is right. The company runs Enterprise Frontier Safeguards (EFS), in beta, on Claude Models on Google Cloud (Google managed). A platform replaces its EFS key by creating another key and saving it the way a new bucket is saved, signed in as an admin.

The second half has to go. The old key must keep working until it expires, since Anthropic still needs it for the data already stored. Key availability matters in general: when a project's key is unavailable, requests from the end customers who use it, to any Claude model, can be refused within about an hour.